**Q: Who came up with the fridge-photo recipe feature at Mid-Ohio Food Collective? A developer?**

No, it was the food bank's Director of Research and Nutrition, who works outside engineering. Anthropic's case study explains that non-engineering staff at Mid-Ohio Food Collective prototype with Claude on their own and then hand working ideas to the engineering team to ship. Her feature lets someone photograph the contents of their refrigerator and pantry and get back healthy recipes they can make that night with what they already have. Engineering took her prototype to production in days.